Signing requests to Claude in Amazon Bedrock with temporary credentials obtained through a corporate login follows a fixed sequence. The developer signs in with the company's identity provider, assumes a role, and receives credentials from AWS STS for a session of up to 12 hours. An administrator prepared that role earlier, naming the SAML, OIDC or AWS Identity Center provider in the trust policy and restricting `bedrock-mantle:CreateInference` to allowed model ARNs in the permissions policy. This path is called IAM assumed roles.